The gap between having an idea and having production software is getting smaller, Anthropic argued, and the most leverage goes to teams that are "designing for the AI exponential—not reacting to it." Anthropic identified this as the one shift that all sessions circled at its San Francisco 2026 developer conference. The claim appears in the company's recap of Code w/ Claude SF 2026, titled "Building on the AI exponential."